**Q: I've set `include_archived = true` on `anthropic_service_accounts` and now everything is mixed together. I'm guessing `archived_at` is what tells me which accounts are archived?**

That guess is right. In the Anthropic Terraform provider's `anthropic_service_accounts` data source, a service account is archived if its `archived_at` attribute is set. You find it on each entry of the `items` list.

```hcl
data "anthropic_service_accounts" "everything" {
  include_archived = true
}
```

Two other attributes record time. `created_at` gives when the service account was created, and `updated_at` gives when it was last updated. All three are read-only Strings, and `archived_at` is the one documented as marking an archived account.